An empty shortlist is a legitimate outcome of a Claude API cost review. The shortlist holds the cost levers, such as prompt caching or batch processing, whose potential savings justify validating them. When the bill is small, none may qualify. The review counts as successful in that case, and the finding is reported plainly: nothing in the workload is worth changing.